`networkPolicy.egress.enabled: true` switches on the egress policy of the Helm chart for a Claude Enterprise MCP tunnel. The policy is optional, and `networkPolicy` stays out of `values.yaml` unless you use it. When the policy is on and the network has a forward proxy, set `networkPolicy.egress.anthropic` to that proxy's port and IP ranges.

```yaml
networkPolicy:
  egress:
    enabled: true
    anthropic: {port: 3128, cidrs: [10.20.0.15/32]}
```